A genomics pipeline annotates sequences through two separate Bedrock integrations, written by different teams. The platform engineer wants one Claude Mythos version for a shared test of what happens when an annotation request gets turned down.

Claude Mythos 5.1 is the version to test. The behavior is a classifier refusal: a safety check declines a Messages API request, and a normal HTTP 200 response arrives with `stop_reason` set to `refusal`. Among the Claude Mythos models, only Claude Mythos 5.1 is listed for it on both Amazon Bedrock and Amazon Bedrock (bedrock-runtime). Claude Mythos 5 appears on the first list only, and Claude Mythos 5.2 on the second only.

Claude Models on Google Cloud and Microsoft Foundry (hosted on Anthropic) also list Claude Mythos 5.1, while Claude Platform on AWS and Microsoft Foundry (hosted on Azure) do not. The test asserts that both integrations read `stop_reason` before the content.